**Headers that get replaced on Managed Agents calls (Claude API PHP SDK)**

Managed Agents methods and the tool runner in the Claude API PHP SDK supply their own set of additional headers with each request. That set replaces whatever the client was configured with instead of being added to it. A developer whose key isn't scoped to one workspace, and who needs `anthropic-workspace-id` sent everywhere, should therefore use a middleware registered in `requestOptions:`. The option to avoid for this purpose is the client's `extraHeaders`.